**Save changes** on a switch to RS256 in the Claude Console starts a transition of up to 2 minutes for a Sign in with Claude (beta) app. Until the switch takes effect, an ID token might arrive signed with ES256 or with RS256. Accepting both algorithms through that period is the recommended handling when it's possible, since a library that accepts just one of them might reject a sign-in.